Of the four mid-conversation features on Claude Platform, only mid-conversation system messages are generally available. That GA status covers the Claude API, Claude Platform on AWS, Amazon Bedrock, Vertex AI and Microsoft Foundry. The other three are betas on the same five platforms, each with its own value: tool changes (`mid-conversation-tool-changes-2026-07-01`, or `inline-tools-2026-09-15` where offered), turn-scoped `clear_at` system messages (`mid-conversation-system-clear-at-2026-08-21`) and per-message `effort` (`mid-conversation-output-config-2026-07-01`). Platforms also restrict which models or APIs accept them.